Credentials for the Usage and Cost Analytics API on Claude Platform are documented for each organization type and each platform, so a developer looks up the entry that matches their own case. This API, whose usage and cost endpoints use a beta header, also comes with a migration table for users of the legacy reports. Both the credential details and the table appear at `https://platform.claude.com/docs/en/manage-claude/usage-cost-analytics-api.md`.